Offering zero data retention (ZDR) on Claude to the customers you serve through Amazon Bedrock means enrolling the AWS account in one of AWS's trusted access programs. The program has a display name and a machine name. In the Bedrock console, look on the **Trusted access programs** page for the **Zero Data Retention for Platforms** card. On the command line, the AWS CLI knows it as `anthropic-zdr-platform`, and its commands are run against `us-east-1`. Requesting access looks like this:

```bash
aws bedrock start-trusted-access-program-account-application \
  --program-identifier anthropic-zdr-platform \
  --region us-east-1
```